**Change request: open our Claude sign-in app beyond the organization**

**Service.** An OAuth app for Signing in with Claude (beta; behavior can change), used by the server behind our listed connector.

**Reason.** **Who can link** is limited to our organization, so anyone outside our Claude Console organization gets "Can't sign in to" our app on Claude's approval page. Opening the app to other people is the fix.

**Impact.** The outcome depends on Anthropic's approval of the app.

- Approved: anyone can sign in after a few minutes.
- Not approved: sign-in is restricted to test users until approval arrives, and members who aren't test users lose it.

**Mitigation.** Our app isn't approved. We can keep up to 10 members by adding them as test users in the same save that opens the app. If a tester later can't sign in while **Who can link** reads **Test users only**, we add that email address to **Test users**.

**Related decision.** The connector's **Continue with Claude** sign-up dialog box needs review as well. The Console might offer **Include your connectors** when we publish, which lets Anthropic turn the dialog box on upon approving the app. We take that route only if the Claude sign-in button can be visible to everyone by then.

**Fallback.** Should the app enter review without the connector, **Submit for review** under **Connectors** on the **Settings** tab might let us join that review from the default workspace. We would still test the connector, show the button to everyone, and check the connector's status.